The office manager of a twelve-person architecture studio has heard that some large firms run Claude through their own cloud accounts, and he wonders whether the studio should copy them. Nothing stops the studio from using claude.ai today.

Standard Claude Desktop on a Team or Enterprise plan is the better fit for him. For an organization that can use Anthropic's first-party products directly, it is simpler to deploy, and it releases new features more quickly than the alternative.

That alternative is Claude Desktop on third-party (3P), a deployment mode that sends model inference through a provider the organization configures. It is designed for organizations whose security, regulatory, or contractual requirements prevent them from sending data through Anthropic's first-party products, meaning claude.ai or the Claude API. Since the studio has no such requirement, he can deploy standard Claude Desktop.